A grant writer at a community theater knows exactly what her application must achieve, and she has a fair sense of what her AI assistant can and cannot do. She still splits the work by mood, handing off whichever part she is tired of that day. The step she needs is Task Delegation, one of three components of the Delegation competency in Claude Academy's AI Fluency Framework Foundations course, alongside Problem Awareness (understanding the goals and the work) and Platform Awareness (knowing what AI systems can do). Task Delegation is the process of strategically dividing work between humans and AI so that the strengths of each are used. She can go through the application piece by piece and assign each by strength, for instance keeping the account of the theater's place in the town and working with AI on the outline.